**Why Office agents traces may name no user**

An administrator inspecting Office agents spans in a custom OpenTelemetry collector may find no email address attribute and no account identifier attribute for the user. That is expected when the organization uses its own model provider (Amazon Bedrock, Google Vertex AI, or a gateway) and not Claude.ai sign-in. Such a direct provider deployment gives the add-in no Claude.ai user identity, which is why `user.email` and `user.account_uuid` never appear on its spans.